**Q: What do I need installed, and what are the steps, to start the MongoDB cookbook's self-hosted sandbox?**

The self-hosted sandbox of the MongoDB Atlas cookbook for Claude Managed Agents needs Docker and the `ant` CLI on the host's PATH. The CLI must be the same build that the `Dockerfile` pins in `ARG ANT_VERSION`; the README installs 1.10.0 from the anthropics/anthropic-cli GitHub releases. With those in place, export the environment ID and environment key and run the start script:

```sh
export ANTHROPIC_ENVIRONMENT_ID=env_...
export ANTHROPIC_ENVIRONMENT_KEY=sk-ant-oat...
./start.sh
```

Finally, create a session that points at that `ANTHROPIC_ENVIRONMENT_ID` and send it a message.